# Design note: learning what a component does by removing it from the workshop SRE agent

The SRE / Incident Response Agent breakout in Anthropic's `agent-sdk-workshop` repository has participants build an on-call assistant and then tinker with its component selection. Two removals are suggested, and each poses a question for the participant to answer by observation.

**Background: the data.** The agent works with five kinds of mock data. These are alerts, metrics, runbooks (written response procedures), past post-mortems (write-ups of earlier incidents), and service status, which holds health state, dependencies and recent deploys. The two experiments relate to the runbooks and the post-mortems.

**Experiment 1: remove `procedure_runner`.** The question here is about orderliness. With the component gone, does the agent still proceed through the runbook steps systematically, or does it skip around? One of the suggested test prompts fits this experiment well: "Is there a runbook for this? Walk me through it."

**Experiment 2: remove `knowledge`.** Without this component the agent cannot check past post-mortems. The open question is whether it then misses the pattern from the Feb 14 incident in the mock data. The suggested test prompt "Has something like this happened before?" asks about that history directly.

**Comparing runs.** The default test prompt, "checkout is alerting on error rate, investigate", can be sent before and after a removal to compare the two investigations. The remaining suggested prompt, "What would you do if the rollback doesn't fix it?", asks what comes after the first recommendation.